**Q: How does the Claude for Financial Advisors plugin check that CAISey's first answer is about the right client?**

Anthropic's plugin has Claude check the household named in the opening answer from CAISey, CAIS's assistant. The answer must name exactly one household, the one asked about, often as a link to its CAIS record, or say it found none by that name, which is `NOTHING FOUND`. When the subject is an account, the answer must also name that account, in the household it names. An opening answer that names another household, or gives figures without naming one, is `IDENTITY MISMATCH`. A question that names no household has no household to check, since its answer is about the fund or topic asked. These rules are in `providers/cais/ask-caisey.md`.